**Q: If I click Keep connected once, everything goes back to how it was, in all my sessions, right?**

Not entirely. When Claude Desktop on macOS 14 or later finds a renamed or moved folder and you choose **Keep connected**, Claude can read and modify files at the new location and run commands that access it. Two limits apply.

First, the choice covers only the session that tried to use the folder. Other sessions that use the same folder stay unchanged, and each one asks on its own.

Second, permission to delete files doesn't carry over to the new location, even if Claude had it before the folder was renamed or moved.